**How to switch a team from API keys to authentication tokens on Claude API version `2026-10-21`**

This procedure assumes `ant` CLI 2.0.0 and the Ruby and PHP SDK releases for `2026-10-21`, with clients built without a credential argument.

**1. Know what wins during the overlap.** While `ANTHROPIC_API_KEY` and `ANTHROPIC_AUTH_TOKEN` are both set, Ruby and PHP send the key. Ruby's `client.auth_token` is `nil`, and PHP's `authToken` property is empty. Both emit `Anthropic: ANTHROPIC_API_KEY and ANTHROPIC_AUTH_TOKEN are both set. Using ANTHROPIC_API_KEY.` Ruby does so once per process on standard error through `Kernel#warn`. PHP uses `error_log()` once per process, meaning each request on a web server.

**2. Unset the key.** That silences the message and lets the token through. Ruby looks in this order: `ANTHROPIC_API_KEY`, `ANTHROPIC_AUTH_TOKEN`, `ANTHROPIC_PROFILE`, the workload identity federation variables, the active profile on disk. It treats an empty key or token variable as unset, so a blank key no longer hides the token. Ruby does this lookup only when `Anthropic::Client.new` receives no credential argument.

**3. Update CLI jobs.** `ant` takes a token from `ANTHROPIC_AUTH_TOKEN` or `--auth-token-stdin`. Jobs that stay on a key use `ANTHROPIC_API_KEY`, `ant auth login`, or a pipe:

```bash
op read op://vault/anthropic/api-key | ant --api-key-stdin models list
```

Either stdin flag reads all of standard input, so supply any request body through flags. `ant auth status` names the credentials by environment variable only.

**4. Handle gateways separately.** If a token is meant for a gateway while the API behind it still takes a key, a PHP client passes the token as `authToken` and adds `X-Api-Key` in a middleware that omits the `withoutHeader` call. The gateway should strip `Authorization` before forwarding, because the Claude API expects one credential per request.